**`use_cache: false` on `web_fetch_20260209`?**

*Users of my live scores assistant sometimes say "check again, right now." We're on `web_fetch_20260209` with the Claude API. Can I force a new retrieval?*

Yes, after moving to a newer tool version. The web fetch tool, which retrieves page content server-side, has a fetch cache. The setting `use_cache: false` bypasses that cache, and it is accepted by `web_fetch_20260309` and later versions, such as `web_fetch_20260318`. Your version predates it. Reserve the setting for two situations: the user asks for fresh content, or the page changes quickly. A request to recheck a live score meets both. For stable pages that nobody asked to refresh, leave the setting off.